`aud` in a decoded Google identity token should read `https://api.anthropic.com` before you attempt the Workload Identity Federation (WIF) exchange for a Claude API access token. Two more claims belong in the same check. `iss` should be `https://accounts.google.com`, and `email` should be identical to the service account address written in your Anthropic federation rule. With all three confirmed inside the Google Cloud workload, go ahead and run the exchange.